Workspaces do the separating on the Claude API, Claude Platform on AWS, and Claude Models on Google Cloud (Anthropic managed). A company that offers zero data retention (ZDR) to its customers ("end customers") on these three platforms gives each group its own workspace: one for eligible end customers and one for those who aren't eligible, for the models its terms cover. The company's own usage goes in a third workspace. On other platforms, that third place is an account, project, or subscription. A company planning to adopt Enterprise Frontier Safeguards uses a separate organization for its own usage instead.